An automated test for a freight-quote agent fails intermittently. It asserts that every response in the agent's tool-use loop contains a thinking block, because the team configured Claude Sonnet 5.5 to work hard. The failures all come right after a rate-lookup tool returns its numbers.

The assertion is wrong, and the configuration is fine. The agent sets the effort parameter with `output_config.effort` at `high` and uses adaptive thinking, the model's default mode, in which Claude determines when and how much to think. Higher effort makes Claude think more readily and for longer, but it carries no guarantee for each request. Follow-up requests that only process tool results can skip thinking at any effort level, the highest ones included.

Raising the level won't make the test reliable. The test and the agent's parsing code should both accept responses that have no thinking block.